**Cleanup, failure and finished advice share one event**

Three quite different things can happen to threads in a Claude Managed Agents (beta) session. One thread is archived, as this request does:

```
POST /v1/sessions/{sid}/threads/{tid}/archive
```

Another runs into an error it cannot recover from. A third existed for a consultation with the advisor (the model the primary thread consults mid-turn), and that consultation is over. All three are example reasons for the same session-stream event, `session.thread_status_terminated`. Its `session_thread_id` and `agent_name` fields tell the client which thread and which agent it concerns.